**Q: We list a mod in our managed settings. Could a plugin that one of our developers installs edit that mod's files or our saved settings?**

Claude Code's built-in sec-default mod refuses both where it is seated. When managed settings list a mod, a person's mod (one an individual installed) is refused a write in that listed mod's folder. A mod's file changes to an organization's saved settings are refused as well. These refusals are part of sec-default's check that keeps a person's mod from carrying out the model's call before it is allowed. That check is best effort, and `allowManagedModsOnly` is the control over a mod that means harm.